# Design note: separate what the app stores from what it displays

**Scope.** A Python chat feature that calls Claude Opus 5.6 through the Claude API.

**Background.** Claude's reply is not a single piece of text. It comes in pieces called blocks and can include more than the answer that people read. The two common kinds serve different purposes: a thinking block carries Claude's thinking before the answer, and a text block carries the answer itself.

**Decision.** Storage and display use different code paths. The conversation history receives every block exactly as Claude sent it. The screen receives only the text blocks:

```python
for block in response.content:
    if block.type == "text":
        print(block.text)
```

This loop reads from `response.content` and changes nothing in the history.

**Why storage is left unfiltered.** On Claude Opus 5.6, a thinking block looks empty by default while still containing the full thinking in encrypted form. A cleanup step that removed empty-looking blocks would delete that thinking, and Claude could not build on it when the next message is sent.

**Why stored content is never edited.** Saved thinking has to match the conversation it came from. If the app changes an earlier message, the system prompt, or the tools (functions that Claude can use), the saved thinking no longer matches. Some models, Claude Opus 5.6 among them, can then lead the API to return a 400 error instead of a reply. The display path therefore only reads from replies and never writes back into the history.